**Q: My own search tool returns all sorts of links from who knows where. Can I keep Claude from fetching those, or pin it to sites I trust?**

Both are possible with parameters on the Claude API's web fetch tool. URLs in client-side tool results (output from tools your application runs) are among those Claude can fetch, along with URLs in user messages and in earlier web search or web fetch results. The `url_sources` parameter can stop client-side tool results from counting, which addresses the links your search tool returns.

To pin fetches to sites you trust, use `allowed_domains`, which restricts fetching to known safe domains. Both parameters are measures to consider when data exfiltration is a concern. Other options are limiting fetches per turn with `max_uses` or disabling web fetch entirely.